**Troubleshooting: a channel you never set up shows in the Claude Tag API's channel list**

*Applies to:* the Claude Tag API (beta, Claude Enterprise organizations only) with read-only mode on. Read-only mode is the state in which claude.ai and Slack refuse certain manual changes to Claude Tag.

*Symptom.* The API's list of channels includes a channel that your automation did not set up.

*What to rule out.* Nobody created it through claude.ai's administrative settings, because read-only mode refuses setting a channel up there.

*Likely causes.* Three allowed actions can set up a channel as a side effect:

1. Someone used Claude in that channel for the first time.
2. Someone saved an allowed setting on the channel. Reply mode (`reply_mode`) is one such setting. Any Claude Tag setting that the API doesn't manage is another, and an organization owner or other people who can save it on a channel may change it.
3. Someone added Claude to the channel in Slack. This cause doesn't apply if Claude is off there.

*If Claude is off and the channel appeared anyway.* Check whether it is a Slack Connect channel, that is, a channel shared with another organization. Adding Claude can set up such a channel even where Claude is off, when Claude can't confirm that the person who added it is a full member of your organization. In that case the channel stores the guest policy `restrict`.

*Cleaning up.* Removing the channel from Claude Tag by hand is refused while the mode is on, unless the channel has a setting that stops the API from removing it. Deleting the channel in Slack is allowed and also takes it out of Claude Tag, but the Slack channel itself is then deleted.